A consultant inherits an old product description writer for an online shoe shop. It still runs on an older Claude model through a cloud provider and resends the same brand guide each time. Does reuse pricing still exist for such a model?

Four retired models keep prompt caching prices, each only on the platforms where it remains available:

* Claude Opus 4.1: Claude Models on Google Cloud (Google managed) and Bedrock
* Claude Opus 4: Claude Models on Google Cloud (Google managed)
* Claude Sonnet 4.5: Amazon Bedrock (bedrock-runtime)
* Claude Sonnet 4: Claude Models on Google Cloud (Google managed)

Per million tokens, both Opus models cost $15 base input, $18.75 for 5-minute cache writes, $30 for 1-hour writes, $1.50 for cache hits (reads of a cached prefix) and $75 output. Both Sonnet models cost $3, $3.75, $6, $0.30 and $15.